Faster analysis of community feedback, a product team more responsive to what users need, and simpler analysis of competitor sentiment are the three gains that Anthropic reported for one software customer. They came from converting what the community said into insights the product team could act on. The customer was Sourcegraph, the product it used was Claude for Work, and the claims appear in Anthropic's Claude Enterprise case study of the company.